On the Claude API, Claude Mythos 5.2 goes by this model ID:

```
claude-mythos-5-2
```

That string is unchanged on Microsoft Foundry, on Claude Models on Google Cloud (Google managed), and on Claude Models on Google Cloud (Anthropic managed). Using it requires that the organization be verified through one of Anthropic's verification programs, because Mythos 5.2 is available only to verified organizations.